Anthropic's best practices for sharing Skills apply to teams of any size and appear in its November 19, 2025 article on creating Skills, the custom instructions that extend Claude's capabilities. There are five: document the business purpose of each skill, assign clear ownership for maintenance and updates, create onboarding materials showing new team members how to implement shared skills, track which skills deliver the most value to prioritize maintenance, and use consistent naming conventions. The article adds that Enterprise customers can work with Anthropic's customer success team on additional deployment options and governance frameworks.